Before approving a rollout, a security reviewer wants to know which engine functions an organization's built-in guard plugin touches. In Claude Code that guard is the sec-default mod, whose hooks are functions `($, e, next)`, and its calls on `$` fall into three groups. It uses `settings.read`, `session.info` and `ui.log`, the last for the debug log and for the one line a person reads when something held over a plugin of theirs. For `forceHotReloadPrompt` it uses `ui.ask`, `store.get`, `store.set`, `fs.read` and `fs.write`. With `tool.check`, `fs.stat`, `fs.list` and `env.get` it tells whether a mod repeats a call or writes a settings file or a listed mod, and whether the plain prompt (an ask that names nothing and that no host answers) holds. It continues to the `append` tier with `next.to`, which only a plugin in a managed tier may do.